Missing events at the start of a Claude Managed Agents (beta) turn can come from call order. If a TypeScript client sends its `user.message` and opens the session's event stream afterwards, anything the session did in between is absent from that stream, since a stream carries nothing from before the moment it opened. Reversing the calls removes the gap: await `client.beta.sessions.events.stream(session.id)`, then call `client.beta.sessions.events.send(session.id, { events: [...] })` while the stream is live. This ordering is called stream-first.